# Decision guide: does Supermetrics Marketing Analytics fit your marketing stack?

Four questions help a team weigh Supermetrics Marketing Analytics, a plugin in the Claude marketplace. The answers rest on what its listing claims.

**1. Is the work in a covered area?** The plugin is described as covering advertising, analytics, social media, CRM (customer relationship management), ecommerce and email marketing. Within those areas, users can query data, analyze performance and manage ad campaigns on 200+ platforms.

**2. Are your platforms named?** Check them against the supported platforms that the listing spells out: Google Ads, Facebook Ads (Meta Ads), Google Analytics, Instagram, TikTok, YouTube, LinkedIn, Shopify, Google Business Profile, Google Search Console, Amazon Ads, Microsoft Advertising (Bing), Pinterest, Snapchat, Klaviyo, HubSpot and Salesforce. A shop that sells on Shopify, advertises with Google Ads and uses Klaviyo will find all three there. These names are only part of the 200+ total, so a platform missing from them is neither confirmed nor ruled out.

**3. Do you lack a Supermetrics account?** That is not an obstacle by the listing's terms, which say that no existing Supermetrics account is needed.

**4. Is querying data the main goal?** The plugin's tools include `data_query` and `get_async_query_results`, plus three discovery tools: `data_source_discovery`, `accounts_discovery` and `field_discovery`. One tool, `instagram_insights`, carries the name of a specific supported platform, Instagram.